The Ramp Data MCP gives Claude users access to Ramp Data, a body of corporate spend data offered as a plugin in the Claude marketplace. Ramp Data includes two named parts. Ramp Rate covers vendor adoption, pricing, and switching trends. The AI Index covers how businesses are spending on AI. Both parts are reachable from Claude through the same plugin.